A small-business owner who wants funnel conversion in a growth report needs either a connected CRM or a CSV of exported deals. With neither, funnel conversion cannot be shown and revenue trend has to carry the report. That is how the growth-pulse skill works, part of the Small Business plugin that Anthropic keeps in anthropics/knowledge-work-plugins on GitHub. The connector it relies on for the funnel, and calls its spine, is HubSpot, and the CSV deal export yields equivalent views.